**Deprecated means gone? Asking about `claude-opus-4-5`**

*A teammate says Opus 4.5 was shut off on November 23. I'm new here and can't tell deprecation from retirement.*

November 23, 2026, was the announcement date, not the retirement date. On that day Anthropic announced the deprecation of Claude Opus 4.5 and scheduled its retirement on the Claude API for January 22, 2027. The notice covered both identifiers, `claude-opus-4-5-20251101` and `claude-opus-4-5`, so search your code and config for each.

The recommended migration target was Claude Opus 5.5. January 22, 2027, is the Claude API date. For Claude Opus 4.5 on any other platform, the Model deprecations page lists the dates that apply.